Claude Haiku 4.5 was the recommended upgrade for Claude API applications still using Claude Haiku 3. Anthropic made that recommendation on April 20, 2026, the day it retired the older model, whose ID is `claude-3-haiku-20240307`. Staying on the retired model was not an option, because all requests to it returned an error from that date.